**Reading Claude's final response from a Stop or SubagentStop hook**

A hook author who wants the last thing the assistant wrote does not have to open and parse transcript files, as long as the hook handles the Stop or SubagentStop event in Claude Code. Version 2.1.47 (February 18, 2026) began passing the final assistant response text in the input of those two events. The field to read is named `last_assistant_message`.